**How deployment method and cluster count narrow the certificate choice**

Two decisions made early limit how a Claude Enterprise MCP tunnel gets its certificates. One is putting several clusters under one certificate authority (CA): that leaves the pair known as "your own certificates", namely **Your own server certificate** and **Your own CA**, and excludes a setup token. The other is deploying without Helm or Argo CD. A team that applies the stack through Kustomize or `kubectl apply` is left with **Your own server certificate** alone.